On a Thursday afternoon, a staff accountant named Devi has small jobs waiting for three clients: a bakery, a dental office and a landscaping company. She would rather not open a fresh chat for each one, and she wonders whether her usual access would still apply if she moved from one set of books to the next. With the Intuit Accountant Suite connector, which brings a firm's QuickBooks client books and firm permissions into Claude, she can switch between clients in a single conversation. The same role-based access and control stay in place as she does so. Role-based access means that what a person may see and do depends on their role. Devi can work on the bakery's books, move to the dental office, and finish with the landscaper in that one Claude conversation.